A team might hesitate to package many procedures for Claude Code out of concern that each one will fill up Claude's context. The cost turns out to be small, because what sits in context for an unused procedure is just the description that would trigger it. The rest waits until the task arises. This description-only loading is how Claude Code handles skills.